An insurance-free hobby, stamp collecting, still produces big jobs: an auction-catalog app needs 40 collections appraised, and its developer imagines each appraising helper spinning up a team of its own for thick albums.

Claude Managed Agents doesn't support that second layer. With dynamic workflows (beta), an agent writes a workflow, a program that runs many agents and combines their results, and each execution is a workflow run. Only the agent on the session's primary thread can start a run. An agent working inside a run's thread can't start another, so runs never nest.

The developer can flatten the design. A session may start any number of runs over its life, so the primary agent can start a separate run for each thick album, keeping to the default of 10 runs open at once.